**What does `"admin_access": { "type": "listed_addresses_only" }` mean in my allowlist response?**

You're reading `enforcement.admin_access.type` from the Claude Admin API's IP allowlist endpoint (beta, header `anthropic-beta: admin-ip-allowlist-2026-10-22`). While the allowlist is on, this field tells you where its managers, such as admins or owners, can open the settings page to repair a bad write. Your value means they can reach it only from a listed address.

The other value, `any_address`, lets them open it from anywhere, provided the page is available to your organization. Try it from outside the list before you depend on it.

There is a second recovery path: any credential able to replace the list can repair it from an address that remains listed. When both paths fail, contact Anthropic support at https://support.claude.com.